**Review checklist for a grades 3–5 ELA plan**

This list checks a draft against the English language arts (ELA) rules of `k12-lesson-plan-creation`, a skill in Anthropic's `anthropics/k12-teacher-skills` repository.

**Structure, which is the same in every grade band**
- The five sections appear in order: (1) At a glance, (2) Learning goal, (3) Vocabulary & anticipated challenges, (4) Lesson sequence, (5) If you adapt this lesson.

**At a glance**
- The standard is quoted verbatim once, inside a `special` callout, and other mentions use the code plus a short gist.
- One line names the phases with minutes.
- The anchor text shows its title, genre and Lexile if known, or carries the [suggested] flag.
- Materials are plainly named.

**Lesson sequence**
- Every phase of student work (reading, word work, writing, sorting) has at least 3 look-fors, each stating the behavior, its importance for the standard, and what to do.
- Discussion prompts are specific and text-dependent.

**Non-negotiables for grades 3–5**
- All students work with the complex text. Support comes from re-reading, discussion and vocabulary, and no easier text replaces it.
- No question stands apart from the text.
- Students write before they speak in every discussion.

**If you adapt this lesson**
- It comes last, after the exit ticket.
- It names the 2–3 parts the lesson depends on, and the lesson's central representation or routine is among them.
- Each part has a brief reason grounded in research. For grades 3–12 that research is on text complexity; K–2 phonics lessons draw on the Science of Reading.